**Why doesn't `tool_use_id` match my MCP results?**

*I pair calls with results in a Claude Managed Agents event stream using `tool_use_id` everywhere. It only works for some of them. Python SDK.*

Each kind of call has its own closing event and its own ID field. An `agent.custom_tool_use` call is closed by `user.custom_tool_result`, matched on `custom_tool_use_id`. An `agent.tool_use` call is closed by `agent.tool_result`, matched on `tool_use_id`. An `agent.mcp_tool_use` call is closed by `agent.mcp_tool_result`, matched on `mcp_tool_use_id`. In each case the field holds the ID of the tool-use event.

```python
match event.type:
    case "agent.custom_tool_use" | "agent.tool_use" | "agent.mcp_tool_use":
        calls[event.id] = event
    case "user.custom_tool_result":
        states[event.custom_tool_use_id] = "closed"
    case "agent.tool_result":
        states[event.tool_use_id] = "closed"
    case "agent.mcp_tool_result":
        states[event.mcp_tool_use_id] = "closed"
```